Tool input that shows up all at once at the end, as a single burst of `input_json_delta` data, is the result of the Claude API buffering each tool-input parameter. To receive the input while it is being generated, set a flag on the tool itself. In a TypeScript tool definition, that flag is `eager_input_streaming`:

```typescript
eager_input_streaming: true, // stream tool input as it is generated
```